**We want to wire Claude Security into our own workflows. What can we do programmatically, and can it tell our systems when something new turns up?**

The Claude Security API, new in Anthropic's October 21, 2026 release, covers three groups of operations. You can list and read projects and findings, you can resolve or reopen findings, and you can create and manage projects and their repositories. For notifications, Claude Security offers webhooks, which can notify your systems when a new finding lands. The release that introduced the API was made available in public beta for Claude Enterprise customers.